**Stopping an MCP SDK from breaking a Claude Code permission prompt tool**

Your permission prompt tool may return correct allow or deny text and still trigger `Permission prompt tool returned an invalid result`, because the SDK can attach something extra. In the MCP TypeScript SDK, omit `outputSchema` at registration. With `FastMCP` from `fastmcp`, pass `output_schema=None` and return a string. With `MCPServer` or `FastMCP` from `mcp.server`, pass `structured_output=False`. Each choice keeps out `structuredContent`, which a tool used with Claude Code's `--permission-prompt-tool` must not return.